**Q: I run Claude Code from automated scripts in SDK mode. Anything for setting a dollar budget, or for exiting once it sits idle?**

There is one control for each. Claude Code 2.0.28 (October 27, 2025) added the `--max-budget-usd` flag for the SDK, which is the one to use for a maximum budget in US dollars. For idle processes, Claude Code 2.0.35 (November 6, 2025) added the `CLAUDE_CODE_EXIT_AFTER_STOP_DELAY` environment variable. It automatically exits SDK mode after a specified idle duration, which is useful for automated workflows and scripts like yours. They are set in different places: the budget is a flag, and the idle exit is an environment variable.